**Hi! Finance wants one report showing everybody's Claude spending cap and how much they've used so far. Which call gives me that, and does it cover people we never set a limit for?**

Use `GET /v1/organizations/spend_limits/effective` in the Claude Enterprise Admin API (public beta, Enterprise plans with usage credits enabled). Your key needs the `read:spend_limits` scope.

The response's `data` array holds one SpendSummary per current member, a row giving the effective limit and period-to-date spend. Rows are ordered by join date, newest first. Members without a per-user override are included, with a `source.type` of `seat_tier`, `rbac_group` or `organization` showing the default they inherit. Ex-members aren't listed. Results are paged: `next_page` holds a cursor, and it's `null` when no pages remain.